**Sending tool results back didn't refresh my fetch budget**

*So my agent mixes web fetch with my own calendar tool. I post the calendar output in a brand-new Messages API call, and Claude seems to have fewer fetches left. Isn't each call a fresh start?*

No, because `max_uses` is measured per turn, and one turn may cover several requests. A request continues the current turn in two cases: its last message holds nothing but `tool_result` blocks, or it resumes after `pause_turn`. Your calendar reply is the first case, so earlier fetches in that turn remain on the count.

Fetches that Claude ran from code execution through dynamic filtering (`web_fetch_20260209` or later) in those earlier requests are exempt. Resuming with a resumption token under Resumable Messages (beta) also differs: there the limit applies per request.